The Small Business plugin for Claude works across the tools a business already uses: accounting, payments, CRM, design, contracts, email, files and calendar. The user describes a job in plain English. Claude then reads the data, does the work and shows the result before anything sends, posts or pays. The plugin requires a Pro, Max, Ultra, Team or Enterprise plan and is added in Claude on the web or in the Claude desktop app.